**Questions and answers on the Google Analytics by Markifact listing**

*What is the plugin for?*
Its purpose is to let a user report on Google Analytics and configure it while working in Claude. It is offered in the Claude marketplace under the name Google Analytics by Markifact.

*Who made it?*
The marketplace credits Markifact as the maker.

*Which categories is it listed in?*
Two categories appear on the listing: Marketing and Websites.

*What does the Verified label mean?*
The marketplace shows a developer tier for the plugin, and that tier is Verified. Plugins with this tier come from developers whose identity Anthropic has verified. In this case the developer is Markifact.

*What outside address does the plugin connect to?*
The plugin includes a connector that is itself named Markifact, and the listing shows that it connects to api.markifact.com.

*What else comes with the plugin?*
Alongside the connector are two skills. One is named `getting-started` and the other is named `google-analytics`. The full set shown under the heading "What's included" is therefore one connector and two skills.